A PDF that you uploaded to the Claude Files API with `client.files.upload` cannot be fetched back from the API. Where a file came from decides whether it is downloadable: output produced by skills or by the code execution tool qualifies, and user uploads do not. For qualifying files, the Python SDK method is `client.files.download`, which takes the file's ID and needs no beta header on SDK 0.124.0 or later. On Amazon Bedrock and Google Vertex AI there is no Files API.